**When a harness must hold off on compacting**

Suppose a harness using Claude Opus 5.5 finds its conversation has grown too long just after the model called a tool. Compaction, which replaces older history with a summary, must wait, because the assistant turn that made the call needs to return to the Claude API with its thinking unchanged. The same holds for other models with preserved thinking, where thinking blocks are verified against the prior conversation. The state to test for is a `tool_use` block with no `tool_result` yet, meaning the conversation is in the middle of a tool round.